# Data-model sketch: a status column for records mirrored from the Claude Compliance API

Suppose an application keeps one row per chat, file, project or session that it has fetched through Anthropic's Compliance API. A boolean `deleted` column is too coarse for what a 404 can mean. Four values fit better.

```python
from enum import Enum

class RecordStatus(Enum):
    GONE = "gone"
    NOT_STARTED = "not_started"
    STALE_ID = "stale_id"
    UNKNOWN = "unknown"
```

`GONE` suits a previously known ID whose 404 names the resource. Usually the content was removed by a Compliance API delete, which cannot be undone, or by a retention policy. With files and artifacts, a user deleting the chat in claude.ai has the same effect.

`NOT_STARTED` belongs to a remote (cloud) session in the `pending` state. Provisioning has not finished, no transcript exists yet, and the messages endpoint keeps returning 404 until the session starts.

`STALE_ID` covers a file in the new projects experience. An ID issued before the file's most recent save usually returns 404 while the file itself remains.

`UNKNOWN` is the accurate value for a project in the new projects experience after an ambiguous response. A 404 is inconclusive because the API does not return every such project. Two kinds of 403 are inconclusive in the other direction: `organization_compliance_restricted` and the 403 that has no error code can each follow an earlier delete that succeeded.

Event history can sit in a separate table fed from the Activity Feed at `GET /v1/compliance/activities`. Its `activity_types[]` filter takes activity-type strings, for example `claude_chat_created`.